**I defined `hooks` and a list of allowed hook URLs inside `managedSettings` in my Agent SDK app. The hooks never fire. Did I get the syntax wrong?**

The problem is the location. Claude Code ignores `hooks` when it arrives through the Agent SDK's `managedSettings` option, and it also ignores `allowedHttpHookUrls` or `httpHookAllowedEnvVars` there when they contain entries. Move those keys to the SDK's `settings` option.

`disableSkillShellExecution: true` is different: passed in `managedSettings`, it takes effect. That requires Claude Code v2.1.309 or later, or TypeScript Agent SDK v0.3.309 or later. Remember that `managedSettings` values are parent settings, the ones a host application supplies, and Claude Code can ignore them where an administrator deploys managed settings and hasn't let an embedding host add policy.